**Q: Are there setups where the `allow-scripts` fix for Claude Code on npm 12 is the wrong move? I run some projects with pnpm 10.**

There are two, and in both you should use Claude Code's native installer. The `allow-scripts` fix means adding `@anthropic-ai/claude-code` to your user npm config so that npm 12 runs the postinstall step, and it is meant for a global npm install.

The first case is a local install in `~/.claude/local`. The second may be yours: `package.json` scripts that call `npm install` and that you run with pnpm 9, pnpm 10, Yarn 1 or another tool that passes them this setting. On npm 12.1 and later, those installs can fail with `EALLOWSCRIPTS` once the setting is saved. Check whether your pnpm 10 projects have such scripts.